**Q: Nobody has touched our Tunnels API key since install day. Surely it's harmless to leave active while we migrate the MCP tunnel?**

It should be revoked before the migration begins. Helm writes the key into its release history Secrets, so the key can be recovered from the cluster for as long as it remains unrevoked, whether or not anyone has used it lately.

If your Claude Enterprise research preview tunnel was installed with a Tunnels API key, ask someone with the Owner or Primary Owner role to revoke it. That person goes to **Organization settings > Tunnels** in claude.ai and clicks **Manage keys** under **Tunnels API**. This isn't a one-time cleanup: each time such a key is used later, ask for it to be revoked again afterward.